# Removing an mcpdo daemon left by a different Inspector release

An `mcpdod` daemon started by one MCP Inspector release is refused by mcpdo commands from another, and the fix depends on its age. If it is recent enough to answer the `hello` token challenge, `mcpdo daemon stop` shuts it down, and the error you saw was `daemon_version_mismatch`. A daemon older than the challenge fails it and is out of reach of the stop command too. Kill it with `pkill mcpdod`, or through Task Manager on Windows. That older case is reported as `daemon_unverified`.